**400 error on a Claude Managed Agents `user.interrupt`**

*"New to Managed Agents here. My interrupt call has worked all week, and today it came back with a 400. The payload hasn't changed apart from the thread ID. Where do I look?"*

Look at the state of the thread you named. In Claude Managed Agents (beta), a `user.interrupt` whose `session_thread_id` points to a thread that has already terminated fails with a 400 error.

This differs from interrupting a thread that is idle with stop reason `end_turn` or `budget_reached`, which is simply a no-op. A finished turn is tolerated, but a terminated thread is rejected. If your client stores thread IDs from a multiagent session and reuses them later, confirm the thread has not terminated before sending the interrupt, or handle the 400 in your error path.